Removing a transcript from Claude Managed Agents (beta) takes an action by the developer. Say an agent produced a Slack digest for a user named Alice: the transcript of that work is kept until someone deletes it. The reason lies in the kind of object that holds the transcript, because Managed Agents sessions are stateful resources.